Everything worked until a bike-share operator's developer put a new proxy in front of the Python service that vets staff requests to Claude. Since then, every call has been rejected as unsigned, although the log shows `Webhook-Signature` arriving.

The service is an AI security server for Inference hooks, a Claude Enterprise feature. Anthropic signs its requests according to the Standard Webhooks specification with three headers: `webhook-id`, `webhook-timestamp` and `webhook-signature`. The names leave Anthropic in lowercase, but proxies are free to re-case them, so an exact-match lookup misses. The server has to look them up case-insensitively:

```python
lowercased = {name.lower(): value for name, value in headers.items()}
message_id = lowercased["webhook-id"]
timestamp = lowercased["webhook-timestamp"]
signatures = lowercased["webhook-signature"]
```